Rewording a single tool description in a Claude request is enough to lose the whole prompt cache, and altering a tool's name or parameters has the same result. A change to the system prompt does less damage, invalidating the system and messages caches while sparing tools. Both outcomes follow from invalidation flowing from the changed level to all later ones in the prompt caching hierarchy, ordered `tools`, then `system`, then `messages`.